**Creating a memory through Google Cloud instead of the direct Claude API**

A developer who uses Claude through Google Cloud (Anthropic managed) can still write new text documents, called memories, into a memory store. The operation is Create a Memory, a beta endpoint of the Claude API that is reached with `POST /v1/memory_stores/{memory_store_id}/memories`. What differs on this platform is the destination of the request. Direct calls are addressed to `api.anthropic.com`, while the Google Cloud (Anthropic managed) version of the call is addressed to `claude.googleapis.com`.